**Comparison: events and endpoint calls in Zoom's `@zoom/rivet`**

Zoom's Rivet JavaScript package, `@zoom/rivet`, has a few key API shapes. They are recorded in the Rivet Reference Map, a file in the rivet-sdk skill of the partner-built Zoom plugin for Claude. Two of the shapes are full call patterns that start from a `client` object, and they differ in the property they go through and the arguments they take.

| | Event subscription | Endpoint wrapper |
|---|---|---|
| Property on `client` | `webEventConsumer` | `endpoints` |
| Method | `event` | an operation within a group |
| Arguments | two: `eventName` and `handler` | one object: `{ path, query, body }` |

Subscribing to an event looks like this:

```
client.webEventConsumer.event(eventName, handler)
```

Calling an endpoint wrapper looks like this, with `<group>` and `<operation>` standing in for actual names:

```
client.endpoints.<group>.<operation>({ path, query, body })
```

A third shape belongs to the event side. Rivet offers event shortcuts, and the map names three as examples: `onSlashCommand`, `onButtonClick` and `onChannelMessagePosted`. It lists them by name only and shows no arguments for them.

Both sides also appear in what the map says a Rivet module generally exposes. The endpoint side has an `*Endpoints` wrapper class, and the event side has an `*EventProcessor`, with the asterisk marking the variable part of each name. Alongside them a module generally provides `*Client` classes (one or more), the receivers `HttpReceiver` and `AwsLambdaReceiver`, and shared option, type and error surfaces.